# Timing: how fast a Claude Tag credential change takes hold

A Claude Tag Bundle can hold credentials, the secrets that let Claude call outside services from Slack. The Claude Tag API, a beta for Claude Enterprise organizations only, rotates and deletes them. Each operation has a schedule, and neither reaches into the outside service, where the secret itself is valid.

**Rotation has three moments.** The first comes before any write: retrieve the credential and confirm its hosts and settings, along with its token endpoint if it has one. Another person might have edited them, and they'll govern the new secret. The second moment is the update. Within about a minute, Claude Tag switches to the new value, and the switch covers work that's already running. The third is revocation of the old secret at the service, which should come a few minutes after the update. Until then, leave the old secret valid.

| Moment | Action |
| --- | --- |
| Before | Read the credential and check hosts and settings |
| Start | Send the update |
| Within about a minute | Claude Tag uses the new secret |
| A few minutes later | Revoke the old secret at the service |

**Deletion runs on a similar clock.** The access that the credential gave Claude ends within about a minute. No amount of waiting affects the service, though: it goes on accepting the secret. A leaked secret therefore needs both a delete on the Bundle and a revocation at the service.

**Deletion is also permanent.** There is no undo, and no Claude Tag API response contains the secret. Adding the credential again means supplying the secret yourself, so the time to save a copy that you might need is before the delete request.